**Checking someone else's repository before using Claude Code in it**

When you get a repository written by someone else, go through each `.mcp.json` file and each `.claude/` folder in it first, including any nested in subdirectories. The reason is that a folder's files gain the ability to execute commands on your machine, by routes such as hooks or the `apiKeyHelper` setting, from the moment you trust it. Do this review before accepting Claude Code's workspace trust dialog.